Technical writer Sam keeps setting phone alarms labelled "push the branch" and then missing them while deep in a Claude Code session. He needs a single nudge, not something that repeats.

Claude Code handles one-time reminders through natural language, with no need for `/loop`, the skill meant for repeating prompts. He types either a clock time or a delay:

```text
remind me at 3pm to push the release branch
```

```text
in 45 minutes, check whether the integration tests passed
```

Claude schedules a single-fire task, pins the fire time to a specific minute and hour with a cron expression, and confirms when it will fire. The task deletes itself after running, so nothing is left to clean up. The reminder is session-scoped, which means it belongs to that Claude Code session.